**Q: One Claude call in my app should run in the US and the rest can run anywhere. Do I need a second workspace for that?**

A second workspace isn't needed. The Messages API has an `inference_geo` parameter that controls where model inference runs for one specific request, and you can add it to any `POST /v1/messages` call. Send `inference_geo="us"` on the call that should stay on US-based infrastructure and leave it off the others.

Requests that omit the parameter use the workspace's default inference geo, so a workspace-wide default is the alternative when most traffic should go to one geography. Two conditions apply. The model must be Claude 4.6 or later, since earlier models return a 400 error for this parameter. The value must also be among the geos that the workspace allows.